Teams can use Base44, an app-building platform powered by Claude, to build internal AI assistants, meaning AI tools made for specific team needs. Its Claude Marketplace listing offers three examples: a policy Q&A bot, a pre-call briefer and a contract generator. Each assistant built this way works on the organization's own internal data.